GitLab Duo is the name of the AI-powered features on GitLab's DevSecOps platform. GitLab chose Anthropic's Claude 3 models to power those Duo features. According to Anthropic's customer story on GitLab, the company had two reasons for the choice: the performance of the models and the fully featured developer experience.